**Q: Autodesk Product Help MCP Server: read-only, correct?**

Correct. The Claude marketplace listing for the Autodesk Product Help plugin describes its MCP server as "a secure, read-only interface." Three actions are named for AI tools that use it: they can search, navigate and retrieve trusted Autodesk help content. All three are ways of finding and reading documentation, which fits the read-only description. The content in question is Autodesk's official product documentation, and the words "secure" and "trusted" are the listing's own characterization of the interface and of that content.